**What's wrong with "Use this if you need it"? Seems kind.**

On below-tier worksheets, Anthropic's `k12-lesson-differentiation` skill tells Claude to avoid that phrase, along with "Here is a sentence starter." The skill, which lives in the `anthropics/k12-teacher-skills` repository and adapts a lesson into below, at and above proficiency versions, gives a short reason: such wording names the support as a crutch. This falls under its asset-framing rule, which says that language students read on below-tier pages must not signal reduced expectations. The support is meant to be there as an ordinary part of the task, so it doesn't come with a line suggesting that only some students would need it.